A bakery owner uploads one photo of a cake and asks Claude for a short promo video, naming no model. A model that animates a single picture looks like a plausible match. May Claude just choose it?

Under the QuickDesign skill in the anthropics/claude-plugins-community repository, it may not. The card for `seedance-2.0-i2v` (Seedance 2.0 Image-to-Video) says, "Don't pick this model autonomously." When Claude is considering i2v, it has two permitted routes. It can default to `seedance-2.0-r2v`, Seedance 2.0 reference-to-video, or it can route the choice through `AskUserQuestion` and let the user explicitly pick i2v.

The card ties this instruction to cardinal rule #0 in the skill's `SKILL.md`. Its reasoning is that R2V accepts her one photo cleanly through `--reference-image`, while i2v silently forfeits the `@Image1` grammar, multi-product references and voice continuity.